**Where Claude Code sends logs and traces under detailed beta tracing**

Logs and traces from Claude Code normally leave through the OpenTelemetry logs and traces exporters. Once the beta feature called detailed beta tracing is active, they take a different route and bypass those exporters. Anyone looking for that data should check the address in `BETA_TRACING_ENDPOINT`, because Claude Code exports both signals there. A developer's own value may not survive startup: v2.1.251 and later drop it if an administrator's managed setting determines the destination of logs or traces.